A Claude plugin is a group of files that can teach Claude how to do a specific job. The files encode a team's methodology, its workflows and its tool connections. A plugin can include three types of components: skills, which hold knowledge and workflows; connectors, which link Claude to tools; and sub-agents, which are specialized helpers for complex tasks. When a user has Claude build a plugin, Claude chooses the right combination of these components from the user's description. Plugins are available on all paid plans: Pro, Max, Ultra, Team and Enterprise.